What technologies does a given company use, what do its spending patterns look like, and what is its firmographic profile (the descriptive information about it as a business)? A Claude user can query detailed data on all three of these questions through a plugin listed in the Claude marketplace on claude.com, called Phoenix by HG Insights.